Programmatic tool calling lets Claude call your tools from code in a code execution container. On the Claude API, the Messages API supports it for these models:

- Fable: Claude Fable 5.2, Fable 5.1 and Fable 5
- Mythos: Claude Mythos 5.2, Mythos 5.1, Mythos 5 and Mythos Preview
- Opus: Claude Opus 5.6, Opus 5.5, Opus 5, Opus 4.8, Opus 4.7, Opus 4.6 and Opus 4.5
- Sonnet: Claude Sonnet 5.6, Sonnet 5.5, Sonnet 5 and Sonnet 4.6
- Haiku: Claude Haiku 5.5